The `k12-lesson-plan-creation` skill in Anthropic's k12-teacher-skills repository has a fallback for when the Learning Commons Knowledge Graph is not connected: Claude is to draft from best knowledge and add a footer. For English Language Arts the footer reads "Generated without the Learning Commons Knowledge Graph. Standards and misconceptions reflect general best practice." For Science it reads "Generated without the Learning Commons Knowledge Graph. Standards and OpenSciEd alignment reflect general best practice."